Context editing is a context-window tool on the Claude API, not a savings lever. It clears old tool uses or thinking so that a long conversation has space to continue. Each clearing pass rewrites the cached conversation, which works against prompt caching. In the run measured for Anthropic's platform docs, the feature cost more than it saved, so the reason to turn it on is a need for room in the window and not a wish for a lower bill.